Three parts make up the architecture of Claude Managed Agents in the account given by the launch-your-agent skill. One part decides: the model together with its harness of system prompt, decision logic and tool routing. A second part executes, inside a sandboxed environment. A third part records, as a persistent log of every event that occurred. According to the skill, Anthropic's engineering blog names these the brain, the hands and the session, in that order.